**`predefined_agents` is a snapshot**

The `predefined_agents` list in a Claude Managed Agents (beta) `multiagent` block names the worker agents that an orchestrator agent can delegate to. The list is snapshotted at the moment the orchestrator is created or updated. As a result, changing a worker's definition takes a second step: you must update or recreate the orchestrator afterward so that a new snapshot is taken.